Rafael blocked Slack in a custom role for his marketing department, then tested from his own Admin account and still saw it. A copywriter with the User role sees it too, and Rafael suspects the block didn't save.

The block simply doesn't reach those accounts. On Claude Enterprise plans, connector permissions (the role settings that control connected apps and their tools) apply only to members whose role is "Custom." Members with the User, Admin, or Owner roles see every connector enabled for the organization, subject to the organization-wide tool policies per connector. Owners and Admins always see every connector so they can configure it, whatever any role's connector permissions say.

To restrict the copywriter, Rafael sets her role to "Custom" and adds her to a group assigned to the role. A "Custom" member's account is the valid test.